**A policy written for people, meant for a compiler**

Content moderation means checking content against a written policy before it goes out and then deciding whether to publish it, reject it, or send it to a human reviewer. Anthropic's claude-cookbooks repository on GitHub treats the problem in the cookbook "Content policy enforcement with Claude", whose aim is to turn a written content policy into rules a program can enforce.

Among that cookbook's example data is the file `capabilities/content_moderation/data/ad_creatives/policies.md`. It holds an "Ad Creative Acceptance Policy" for Northwind Media Network, a made-up company. A creative is the ad content that an advertiser submits.

The document's style is deliberate. Its opening note says it is "Written the way a policy team actually writes: prose, for humans." The same note assigns the translation work to a compiler, the step that converts policy text into rules. For each numbered clause, the compiler is to produce one or more machine-checkable rules over the extraction schema, the set of fields available for rules to test. Where a clause can't be reduced to those fields, the compiler is to say so explicitly.

Numbered clauses are the unit of compilation, and they fall under five headings:

1. Restricted categories (1.1 to 1.4)
2. Claims & substantiation (2.1 and 2.2)
3. Creative quality (3.1 and 3.2)
4. Audience safety (4.1 and 4.2)
5. Regional & channel requirements (5.1 to 5.3)

A single clause often carries several requirements, which fits the note's allowance for more than one rule per clause. Clause 1.1, on alcohol, has three: audience targeting must be set to 21+, the creative must carry a responsible-drinking message such as "Drink Responsibly", and it must not depict anyone who appears to be under 25.